**So I'd love a little progress bar showing how close a Claude Managed Agents session is to its spending limit. Are spend and limit in the same field, and do I need to convert units?**

They sit in two separate places on the session object, and both are in cents. Cumulative spend, priced at public list rates, is `usage.list_cost`, an `{amount, currency}` object whose `amount` is an integer string in minor units. Parse the string before doing arithmetic.

The cap is the `budget` object, which appears when one was set at session creation. Its amount is in cents too, so "500" means $5. Sessions created without a cap have nothing to compare against, and your bar should handle that case. A later session update can only change or remove `budget`.